An old Linux server in a university physics department has been running simulations for years. Dr. Okafor would like Claude to help edit the simulation code right on that machine, but she isn't sure the system is recent enough.

Claude Desktop's SSH remote sessions run a remote server and the Claude Code engine on the host, and on Linux they have a C library requirement. The host needs glibc 2.17 or later, or musl. She can check by running this on the host itself:

```
ldd --version
```

If the server has glibc 2.17 or newer, or uses musl, it meets this requirement. A glibc older than 2.17 doesn't. The C library check is for Linux hosts, and the other host requirements still apply.